An outdated or deprecated API must not appear in a Zoom skill contribution without a note saying so, and proprietary code must not be copied without permission. Unverified information, speculation about undocumented behavior and over-engineered examples are ruled out as well. These five prohibitions make up the "Don't" list in the quality standards of CONTRIBUTING.md for the partner-built Zoom plugin, in the GitHub repository anthropics/knowledge-work-plugins.